A managing director has been burned before: a model arrived finished, and a wrong prior-year figure had already spread through every sheet. He wants to see the work in stages this time.

The 3-statement-model skill from Anthropic's anthropics/financial-services repository builds those stages in. Claude is told to stop and confirm with the user at five points:

1. After mapping the template, showing which tabs and sections it identified, before touching any cells.
2. After populating historicals, confirming that values and periods match the source data.
3. After the Income Statement projections, running subtotal checks before moving on.
4. After the Balance Sheet, before starting the Cash Flow Statement.
5. After the Cash Flow Statement, before finalizing.

The skill explicitly forbids populating the entire model end-to-end and presenting it complete. Breaking at each statement is meant to catch errors early.